# Briefing: what the internal-investigation skill leaves to people

The internal-investigation skill belongs to the employment-legal plugin in Anthropic's claude-for-legal GitHub repository. It lists its own limits, and each one leaves a task with a person.

**Discipline.** The skill does not make disciplinary decisions. It supports the attorney's findings, not HR's action.

**Privilege.** No guarantee of privilege comes with its output. In the skill's words, "privilege depends on how the investigation is structured, not on how the memo is labeled."

**Unreadable files.** Documents in formats that cannot be parsed are not processed. They are flagged for manual review.

**Interviews.** The skill logs interview notes. It does not interview witnesses.

**Upjohn warnings.** It tracks whether these warnings were given, and it neither gives nor replaces them.

Whether the warnings were given comes up again when a non-lawyer wants to answer a demand, charge or complaint and has not reviewed the response with an attorney. The skill then supplies a brief to carry to one. Upjohn warnings, given or not, appear in the part on what the investigation surfaced, beside the findings by allegation, the documents reviewed and the witnesses interviewed. The brief also states the allegation, the forum and the deadline. It lists unresolved evidentiary threads or credibility contests, what the proposed response says and implicitly concedes, and open questions. Its risk items are privilege waiver, inconsistent factual statements and a missed affirmative defense.

The choice of next step also rests with a person. Claude is told to end with a decision tree customized to the work just produced. Five default branches serve as a starting point and are not fixed: draft the X, escalate, get more facts, watch and wait, something else. The lawyer picks among the options.